A museum's web developer wants visitors' questions answered from hundreds of exhibit catalogs. She has been pasting in whichever catalog seems relevant before each request to Claude on Amazon Bedrock, and she needs to learn how to find the right passages automatically.

Her topic is Retrieval Augmented Generation (RAG), which has its own section in the Claude Academy course Claude with Amazon Bedrock. Following an introduction, the lessons teach text chunking strategies and text embeddings, then the full RAG flow and implementing the RAG flow. The later lessons are BM25 lexical search, a multi-search RAG pipeline, reranking results and contextual retrieval. She will find this section between Tool use and Features of Claude, and it ends with a quiz on Retrieval Augmented Generation.